"Required" is the publishing option that keeps a Claude Cowork plugin on. When the owner of an organization's private marketplace (the admin-managed catalog of company-approved plugins) publishes a plugin as Required, it is installed and stays on, and users cannot turn it off. The option is useful for things like compliance checks that everyone needs to run the same way.